**Q: If I give a Slack channel its own Claude Tag instructions, those override whatever instructions were set higher up, same as the model setting. Have I got that right?**

No. For `model`, the nearest settings level that sets it decides, but `instructions` follows another rule: instructions add up. The text of every settings level that sets it is joined, broadest first, so a channel's own text does not displace the text from the levels above it.

You can see this with the Anthropic Terraform provider's `anthropic_beta_claude_tag_slack_channels` data source. Setting `include_inherited = true` makes `settings` hold what applies in the channel, and the `instructions` member of `sources` lists every level that contributes text, broadest first, in the order the text is joined.